Editing an existing key will not clear a missing-scope 403 from the Claude Compliance API if the key starts with `sk-ant-api01-...`. Scopes on that kind of key are immutable after creation, so a developer who needs `read:compliance_activities`, for instance, makes a new key with that scope selected and sends requests with it. The key type that follows this rule is the Compliance Access Key.